Refreshing a linked account in Anthropic's Verification Portal depends on verification access, the access that you grant Anthropic in your cloud during linking. For an AWS account or a Google Cloud project, removing that access leaves the account linked but blocks the refresh. You can't refresh the linked account until you grant the access again.